Wedding photographers using an archive app want to type "sort last Saturday's shoot into folders by hour" and have it happen on their studio workstation. Today Claude replies with terminal commands in prose, and the developer scrapes them out of the text with a regular expression.

The Claude API offers the bash tool for cases in which Claude needs to execute shell commands. It is Anthropic-provided and client-side: Claude emits the commands as tool calls, and the developer's harness (the app code that handles those calls) executes them. Anthropic provides a reference implementation to start from.

Bash can perform almost any action, but the harness sees only an opaque command string. A hard-to-reverse action such as deleting photos is a candidate for a dedicated tool with typed arguments, which the app can gate behind the photographer's confirmation.